`client.messages.create` receives a multi-turn conversation through its `messages` parameter in the Claude TypeScript SDK. The history is declared first as an `Anthropic.MessageParam[]`, with the earlier user turn, the earlier assistant reply and the new question in order, and is then passed along with the model and the token limit.

```typescript
const messages: Anthropic.MessageParam[] = [
  { role: "user", content: "My name is Alice." },
  { role: "assistant", content: "Hello Alice! Nice to meet you." },
  { role: "user", content: "What's my name?" },
];

const response = await client.messages.create({
  model: "claude-opus-5-6",
  max_tokens: 16000,
  messages: messages,
});
```